# Two engineers discuss a chat message and a finished job

Priya and Tom maintain a travel assistant built on the Claude API's async tools, where a slow custom tool is answered with a running result and its output follows as a late result. The wait tool is declared and their models support the feature. Claude has ended its turn while a fare search runs.

**Tom:** The user typed a question, and the fare search finished a second later. Which goes first?

**Priya:** One `user` message holds both, with the result ahead of the text. `tool_result` blocks always lead, although their order relative to each other is free. Had nothing been ready, we would send the question normally and leave the call running.

**Tom:** Our cheaper tier runs Claude Haiku 5.5. Same thing?

**Priya:** No. Claude Haiku 5.5 disregards a late result more often when user text sits beside it. There we send the result alone in a request, get Claude's response, and only then send the question.

**Tom:** Suppose the search produces a second output right after the first. Can I append another `user` message for it?

**Priya:** The API merges consecutive `user` messages, so the second message separates nothing. Two results for the same call need a response from Claude in between. If output turns up while a request is in flight, hold it for the message after that request's response.

**Tom:** At least the late result echoes our job ID, so we know the content is ours.

**Priya:** The ID can help Claude tell which call the output belongs to. It says nothing about the content. A late result is tool output, and we handle it as untrusted whether or not the ID appears.